Runners who use a marathon coaching app should get their training plan as an email attachment. The agent has already saved the plan, and the developer holds its file ID, yet the mailer needs the actual contents on the app's own disk. With Claude Managed Agents (beta), a file that the agent wrote to `/mnt/session/outputs/` during a session is fetched from the file's `content` path, and cURL's `-o` flag saves it locally:

```bash
curl "https://api.anthropic.com/v1/files/$FILE_ID/content" \
  -H "x-api-key: $ANTHROPIC_API_KEY" \
  -H "anthropic-version: 2026-10-21" \
  -o downloaded_file.txt
```

The download sends only `x-api-key` and `anthropic-version: 2026-10-21`, with no `anthropic-beta` header. That differs from the request that lists a session's files, `GET /v1/files?scope_id=$SESSION_ID`, which does include `anthropic-beta: managed-agents-2026-04-01`. The URL here takes the file's ID, and the session ID does not appear in it.